Aisha writes tool servers for a sports club in TypeScript and works through the SDK's high-level `McpServer` API. Two new tools will return a list of fixtures and a single member total, and she wonders whether declaring such results means leaving that API.

With the TypeScript SDK reference implementation of Model Context Protocol (MCP) proposal SEP-2106 (created 2026-01-06), it does not. That implementation updated `McpServer` to support an array or primitive `outputSchema`, the schema that describes a tool's result. It is published on npm as `@olaservo/mcp-sdk@1.25.2-sep834.4`. The proposal's demo tools show both root shapes: `z.array(HourlyForecastSchema)` for an array and `z.number()` for a primitive.

Older clients may reject a non-object `structuredContent` (the result value). SEP-2106 therefore requires Aisha's server to emit a `TextContent` block with the serialized JSON alongside each array or primitive result.